# Review briefing: checking a Zoom Team Chat integration

This briefing lists points to verify in Zoom messaging code, based on the patterns in the Zoom plugin's Team Chat skill (`build-zoom-team-chat-app`) from Anthropic's knowledge-work-plugins repository.

**User-level sends.** Code that posts as a user first obtains an access token through OAuth, then calls the Team Chat API as shown here:

```javascript
const response = await fetch('https://api.zoom.us/v2/chat/users/me/messages', {
  method: 'POST',
  headers: {
    'Authorization': `Bearer ${accessToken}`,
    'Content-Type': 'application/json'
  },
  body: JSON.stringify({
    message: 'Hello from CI/CD pipeline!',
    to_channel: 'CHANNEL_ID'
  })
});

const data = await response.json();
// { "id": "msg_abc123", "date_time": "2024-01-15T10:30:00Z" }
```

Confirm that `to_channel` holds a channel ID. The sample response supplies the message's `id` and `date_time`.

**Bot tokens.** Chatbot API code gets its token another way. Look for a POST to `https://zoom.us/oauth/token` whose `Authorization: Basic` header is the base64 encoding of `CLIENT_ID:CLIENT_SECRET`. The content type should be `application/x-www-form-urlencoded`, the body should be `grant_type=client_credentials`, and the token should be read from `access_token`.

**Install and removal events.** Check how the webhook handler treats both ends of the bot's presence. `bot_installed` arrives when the bot is added to an account and is meant for initializing bot state. `app_deauthorized` arrives when the bot is removed and is meant for cleanup.

**LLM replies.** If the bot calls a language model, compare its `bot_notification` case with the skill's pattern. That pattern takes `toJid`, `cmd` and `accountId` from the payload and passes the user's input to an LLM helper with `await callClaude(cmd)`. It stores the result as `llmResponse` and replies with `sendChatbotMessage(toJid, accountId, { body: [{ type: 'message', text: llmResponse }] })`.